Repeated emergency approvals are avoidable for a Claude Enterprise group whose usage jumps at month-end or in a busy season. The administrator can give the group a higher spend cap, or can set individual per-member overrides for the peak and remove them once it has passed. Arranging this ahead of time is known as leaving planned room for spiky work.